`disable_ip_validation` removes the protection that `mcp-proxy`, the proxy in the Claude Enterprise MCP tunnel stack, has against server-side request forgery, and allowing `0.0.0.0/0` has the same effect. Neither is the remedy for an `IP validation failed` log entry. Keep validation on, confirm that the MCP server's address is legitimate, such as one in a Kubernetes Service range outside RFC 1918, and add the narrowest covering range to `upstream.allowed_ips`. The list replaces the defaults, so private ranges still in use belong in it as well.

```yaml
upstream:
  allowed_ips:
    - 10.0.0.0/8
    - 100.64.12.0/22
```